**Our job queue hammered a customer's failing request a few dozen times overnight, all 402s. Did that run up charges, and should it keep trying?**

No on both counts. Under Claude Platform OAuth linked billing (beta), a request that the Claude API refuses before Claude starts a reply bills no one, so neither you nor the customer paid for those attempts.

The retries were still wasted. For a `402` or `403`, resending the same request doesn't help while the cause lasts, so have the queue stop and surface the error. The exception is a new connection's first seconds: after a 403 `user_profile_billing_not_authorized`, wait until about 10 seconds have passed since the code exchange and send the request once more.